A product photo sent by a user, the assistant's earlier replies, and the results returned from tool calls can all be reused across Claude API requests without being processed fresh. So can the tool definitions and system instructions that come before them. The turn matters for some types: pictures and documents are eligible when they sit in user turns, whereas text, tool use and tool results are eligible on either side of the conversation. The feature is prompt caching, which reaches `tools`, `system` and `messages.content` either automatically or through `cache_control` placed on individual blocks.